The Slack notification hook in the advanced reference of plugin-dev's hook-development skill (`anthropics/claude-plugins-official`) is a Claude Code hook script that reports a blocked operation. It reads the hook input with `input=$(cat)`, extracts `.tool_name` with `jq -r`, and posts a JSON `text` message to the URL in `$SLACK_WEBHOOK`. Afterwards it writes `{"decision": "deny"}` to stderr and exits with code 2.

```bash
#!/bin/bash
input=$(cat)
tool_name=$(echo "$input" | jq -r '.tool_name')
decision="blocked"

# Send notification to Slack
curl -X POST "$SLACK_WEBHOOK" \
  -H 'Content-Type: application/json' \
  -d "{\"text\": \"Hook ${decision} ${tool_name} operation\"}" \
  2>/dev/null

echo '{"decision": "deny"}' >&2
exit 2
```